Keeping CLAUDE.md memory files scannable, token-lean, and organized is the stated aim of one plugin in the Claude marketplace. It covers three kinds of work on those files: auditing them, composing them, and refactoring them. All three follow a pattern that the plugin's listing calls "recipe book, not filing cabinet". The plugin that applies this pattern is named Claude Md Composer.